**Which organization pays under Linked billing**

The paying organization is chosen by the customer, who picks it from a list limited to the Claude account that is currently signed in. An organization that this account doesn't belong to won't appear as a choice. Signing in comes first when it's needed, selection follows, and approval completes the visit. All of this happens on the approval page that `auth.claude.com` shows during Claude Platform's Linked billing flow, which is in beta.